**Statistics structures of the Zoom Video SDK for Windows**

`ZoomVideoSDKSessionAudioStatisticInfo` and `ZoomVideoSDKSessionASVStatisticInfo` both hold `latency`, `Jitter`, `packetLossAvg` and `packetLossMax`. The audio structure adds `frequency`, and the ASV structure adds `frame_width`, `frame_height` and `fps`. `ZoomVideoSDKVideoStatisticInfo` and `ZoomVideoSDKShareStatisticInfo` have identical fields: `width`, `height`, `fps` and `bps`. The Zoom plugin's API reference in Anthropic's knowledge-work-plugins repository gives the ASV one as:

```cpp
struct ZoomVideoSDKSessionASVStatisticInfo {
    int frame_width;
    int frame_height;
    int fps;
    int latency;
    int Jitter;
    float packetLossAvg;
    float packetLossMax;
};
```